The agent token is the JWT (JSON Web Token) for the agent role in Zoom Cobrowse, marked by `role_type=2`. According to the "Two Roles Pattern" guide in the partner-built Zoom plugin for Claude, it is created after PIN validation. Once issued, the token is used to load either the agent desk iframe or a custom agent UI. Most real implementations create it third, following the customer session record and the customer token.